**Dated versions of the web tools in the beta Messages API**

In the Claude API's beta Messages endpoint (`POST /v1/messages`), a web tool definition carries two identifying fields. The `name` is how the model calls the tool and how it appears in `tool_use` blocks. The `type` selects a dated version. Versions of one tool share a name, so choosing a version means choosing a `type` string.

Web fetch always uses `name: "web_fetch"` and comes in four versions. Web search always uses `name: "web_search"` and comes in three. Two optional fields, `use_cache` and `response_inclusion`, exist only on some of them:

| `type` | `use_cache` | `response_inclusion` |
|---|---|---|
| `web_fetch_20250910` | no | no |
| `web_fetch_20260209` | no | no |
| `web_fetch_20260309` | yes | no |
| `web_fetch_20260318` | yes | yes |
| `web_search_20250305` | no | no |
| `web_search_20260209` | no | no |
| `web_search_20260318` | no | yes |

The two tools do not have matching lists. The `20260309` date exists only for fetch: `web_fetch_20260309` is the web fetch tool with a `use_cache` parameter for bypassing cached content, and `web_fetch_20260318` accepts that parameter too. The oldest versions also carry different dates, `20250910` for fetch and `20250305` for search.

The `20260318` date is shared. Both `web_search_20260318` and `web_fetch_20260318` take `response_inclusion`, whose value is either `"full"` or `"excluded"`, and no earlier version of either tool has that field. A developer who needs both `use_cache` and `response_inclusion` on a fetch tool therefore has one choice:

```json
{"type": "web_fetch_20260318", "name": "web_fetch"}
```